**An allowlist for an application that routes between models**

An application that picks a Claude model per request can keep a set of the IDs whose requests may pause and resume. Haiku has a single entry, and `claude-opus-4-8` is the only version 4 model included. In Python:

```python
RESUMABLE_MODELS = {
    "claude-fable-5-2", "claude-fable-5-1", "claude-fable-5",
    "claude-mythos-5-2", "claude-mythos-5-1", "claude-mythos-5",
    "claude-opus-5-6", "claude-opus-5-5", "claude-opus-5", "claude-opus-4-8",
    "claude-sonnet-5-6", "claude-sonnet-5-5", "claude-sonnet-5",
    "claude-haiku-5-5",
}
```

These fourteen IDs are the supported models for Resumable Messages, which is in beta.